A "tidy up" button in a board-game publisher's rules-checking tool returns a 400 for certain workers while a long batch is under way. The response includes `error.details.error_code: "workflow_run_open"`.

The button is trying to archive threads that belong to a workflow run, the many-piece job an agent starts with dynamic workflows in Claude Managed Agents (beta, `managed-agents-2026-04-01`). As long as the run is open, a client can't archive its threads, and the request fails with that code. The one exception is a thread the server has already archived, which doesn't produce this error.

Nothing needs retrying, because the client has no archiving to do here. The server archives every run thread itself, no later than the end of the run. The tool can hide the button for any thread whose `workflow_run_id` is not `null`.